To measure load on a résumé-formatting product, a developer adds two queue numbers together and starts more machines when the sum climbs. The product uses Claude Managed Agents (beta) with self-hosted workers, and those two fields from `GET /v1/environments/{environment_id}/work/stats` describe different problems.

`depth` counts items that no worker has claimed yet. It is the backlog, so it should drive fleet scaling and backlog alerts.

`pending` counts items that a worker has claimed but not acknowledged. It isn't a count of jobs being processed: the worker helpers acknowledge each item before they start on it, which keeps the value near zero in normal operation. A non-zero value that persists points to a worker that stalled between claiming and acknowledging.

The developer should replace the sum with two rules: scale on `depth`, and raise an alert when `pending` stays above zero for a sustained period.